**Heavy steps in a Claude Code cloud setup script**

Heavy steps are the usual way a Claude Code cloud setup script overruns the roughly five-minute time budget for building the environment cache. Examples include pulling large Docker images, syncing full dependency trees, and downloading model weights. Steps like these often push the total over the limit, especially when they run one after another. New cloud sessions can then stall on the setup script step or fail with a generic container error before the script is done.